`{type: "agent", id, version}` is the explicit pin for new sessions in Claude Managed Agents (beta). It goes in the `agent` field of `POST /v1/sessions`:

```
agent: {type: "agent", id, version}
```

Without the pin, a session created after an agent update gets the latest version of that agent. With it, new sessions stay on the version named. Sessions that were already running keep the version they pinned at creation.